Why would a request for changes since 18:15 return a case stamped a little before 18:15? An engineer at a warehouse robotics firm sees this in her logs, and her database rejects the insert because the row already exists.

The Safety Cases API, which is in beta and belongs to the Compliance API, also returns Safety Cases slightly older than the time sent in `updated_at[gte]`. It returns a Safety Case again when the case closes, and again when it gets a Safety Notice, which is a message from Anthropic. Repeats are therefore normal. The polling job should look up its stored copy by the Safety Case's `id`, such as `rvc_01Hq3Zt8KpWv5NcR2yLbXs7D`, overwrite that copy if it exists, and add a row otherwise. Updating by `id` also picks up a `status` that changed from open to closed.